Yuki's mobile team has accumulated dozens of custom helpers in Claude Code. Claude often hands a failing test to the wrong one, and a warning about description size has started to appear. Several helpers are described as "helps with code," while others carry paragraphs of instructions in that field.

These helpers are subagents, and Claude uses each one's `description` to decide when to delegate. Every description should be specific enough to single out the right subagent, like this one:

```yaml
description: Debugging specialist for errors, test failures, and unexpected behavior. Use proactively when encountering any issues.
```

The combined set should also stay within the 15,000-token description budget. Claude Code shows the warning when the descriptions of subagents other than the built-in ones exceed that figure. Yuki rewrites the vague entries and moves the long instructions into each subagent's system prompt, which loads only when that subagent runs.